Priya is writing her first Terraform file for a public library's catalogue assistant. She has an API key in her environment and assumes that the provider block for Claude can stay empty, since the key already identifies her account.

On the Claude API, an empty block isn't enough. The Anthropic Terraform provider requires `organization_id` in every provider block:

```hcl
provider "anthropic" {
  organization_id = "00000000-0000-0000-0000-000000000000"
}
```

Priya can get the real value in two places. The Organization settings page in the Claude Console (https://platform.claude.com/settings/organization) displays it, and so does the output of `ant auth status` in a terminal. If she later adds a second provider block, that one needs `organization_id` too. The requirement applies to the Claude API itself; the cloud platforms use other arguments in the provider block.